A workflow like filing each week's reports into the right folders by client can be easier to show than to write down. The Claude desktop app allows a demonstration: open the plus menu in the message box to begin, perform the task one time while narrating it aloud, and select Done. Keep passwords, secrets, sensitive information, and private conversations out of the recording. Claude then proposes saved instructions for review, and once saved they become a skill, which Claude uses to repeat the workflow your way.